At a logistics firm, every Claude API call crosses a gateway whose schema validator rejects anything it doesn't recognize. The team behind a route-review agent on Claude Sonnet 5.6 summarizes old turns in its own code, which makes the thinking in kept turns fail the prefix check that applies to models with preserved thinking. The team wants to send `"drop_block"` as the remedy, but the gateway blocks the attempt.

A gateway that allows only known fields needs two additions to its list: the field `thinking.block_binding`, and this beta value in the `anthropic-beta` header:

```
anthropic-beta: thinking-binding-controls-2026-08-01
```

Without them, the gateway's users can't choose `"drop_block"`. The two must be allowed together, since forwarding the setting after removing the beta header produces a 400 error. In the meantime, the agent can remove the thinking from kept turns itself, and Claude still reads those turns.